**Detect, resend, remain: the refusal retry example**

"Retrying a refused request on another model" is the Claude Platform example for handling a refusal in application code. Its three parts run in order. Detection comes first, and the developer's own code is what notices the refusal. Resending follows, with the request going to a second model. Remaining is the final part: the conversation is kept on that second model. The example presents a sample together with its result.